**Querying someone who left last week**

A former member's past activity stays available in the Claude Compliance API's Activity Feed throughout the full retention window, and the unchanged `user_...` ID is what locates it, through the `actor_ids[]` filter. That ID has to come from somewhere other than a fresh roster, because removal takes a user off the member listing at once. The listing that shows active members only is List organization users.